# Porting note: reusing a billing token client for signing in with Claude

A team whose app already has Linked billing may want to share its token code with signing in with Claude, which is a Beta Service whose behavior can change. The refresh rules in OAuth endpoints and parameters and in Refresh the OAuth tokens cover billing connections only. Sign-in has rules of its own that replace them, so check shared code against the points below.

**Which field matters.** The person's identity comes from `id_token` and from nowhere else in the token response, and that field is returned only when `scope` includes `openid`. An `access_token` also arrives, with `token_type` `Bearer` and `expires_in` `3600` (1 hour), but sign-in doesn't use it.

**Whether a refresh token exists.** Code can't assume one. `refresh_token` is returned only when the sign-in included the `offline_access` scope. `refresh_token_expires_in`, the seconds until it expires, is absent without it.

**Why to refresh.** The purpose is a current ID token, for example to check that the person's access hasn't ended. The token request sets `grant_type` to `refresh_token` and carries the `refresh_token`. The ID token that comes back has fewer claims than the one from sign-in.

**What happens to the old token.** Each refresh response holds a replacement, and the previous `refresh_token` stops working with no grace period. Save the new value, keep one refresh in flight at a time, and never resend a replaced token, since that might end the newest tokens too.

**When to retry.** After a 429, a 5xx, or no response at all, send the same `refresh_token` again, waiting at least as long as any `retry-after` header says. An `invalid_grant` answer to the retry means that the earlier request completed, and the person has to sign in again.